**Can a command that Claude Code sandboxed end up running outside the sandbox without me being asked?**

Yes, with the default behavior it can. Claude Code normally allows a sandboxed command to be retried outside the sandbox. If an allow rule applies, or the session is in `bypassPermissions` mode, that retry can be approved with no prompt, and the command then runs without the operating system's limits on where Bash commands may write.

Strict sandbox mode removes the retry. Turn it on when you rely on the sandbox to contain deletions. It takes effect regardless of whether Claude Code's critical-path check, its inspection of `rm` and `rmdir` commands aimed at protected directories, recognizes the command.